**We review a lot of software deals. My understanding is that the SaaS review in the commercial-legal plugin sits on top of the general vendor review. Have I got that right?**

Yes. In the routing table of `/commercial-legal:review`, part of the Commercial Counsel plugin in Anthropic's claude-for-legal repository, the saas-msa-review skill is described as an overlay on vendor-agreement-review. Five kinds of title send a document there: Subscription, SaaS, Cloud Services, Order Form with auto-renewal, and Software License with recurring fees. The last two carry conditions worth noticing. The table lists an order form when it has auto-renewal, and a software license when it has recurring fees.